**The `md5` field of project document metadata**

`md5` is a string in the response of Get project document metadata, the Claude API compliance endpoint `GET /v1/compliance/apps/projects/documents/{document_id}/metadata`. It contains the MD5 hash of the document content, written in lowercase hexadecimal and computed over the UTF-8 encoded text. The hash corresponds to the `content` field that the sibling endpoint `GET /v1/compliance/apps/projects/documents/{document_id}` returns for the same document.